# Plugin hints: how a CLI recommends its Claude Code plugin

A maintainer of a command-line tool or SDK often also publishes a Claude Code plugin for that tool. Claude Code gives such a tool a way to recommend the plugin at the moment it is used. When the tool detects that Claude Code launched it, it writes a single line to stderr, the `<claude-code-hint />` tag:

```text
<claude-code-hint v="1" type="plugin" value="example-cli@claude-plugins-official" />
```

The mechanism is limited to official listings. The plugin must be in `claude-plugins-official` or in another marketplace that carries one of Anthropic's official marketplace names. The community marketplace, `claude-community`, does not qualify.

Claude Code treats the tag as a message addressed to itself. It takes the line out of Bash and PowerShell tool output before the model reads that output, and then, if its display conditions are met, offers the user a one-time prompt to install the plugin. The line is removed even if the `v` or `type` value is one that Claude Code does not recognize.

A person running the tool by hand has no use for the tag, so the tool should print it only when the environment variable `CLAUDECODE` or `CLAUDE_CODE_CHILD_SESSION` is set.

The prompt is a dialog titled **Plugin recommendation**. It lists the plugin name, the marketplace and the plugin's description, and it opens with a sentence such as "The example-cli command suggests installing a plugin." The command named in that sentence is the first word of the shell command Claude ran, which lets the user notice when the command and the recommended plugin do not match.